# The life of a Claude Tag identity token

Under Federated agent access, Claude Tag obtains identity tokens for its connections to gateways, cloud roles and authorization servers. Anyone building a verifier should know how a token is issued, signed, reused and retired.

**Issue.** New tokens come from an allowance shared by the whole organization. Its agents can request 1,000 at once and then 200 a minute, with all connections counted together (current behavior, may change). Beyond that, a request that needs a fresh token can fail with HTTP 503.

**Signature and claims.** ES256 is the only signing algorithm. A verifier that meets a claim it doesn't recognize must ignore it.

**Reuse.** Claude doesn't fetch a token for every call to a gateway. Within a session, it presents the same token to the same gateway for about five minutes, which is half the token's lifetime, or until the gateway answers that token with a 401 (current behavior, may change). A busy session can also have many tokens in use simultaneously. From the gateway's side, traffic therefore contains a mix of `jti` values, some seen before and some new, and both are normal.

**Expiry.** Each token is valid for 10 minutes, and there is no way to revoke one sooner. Removing a connection stops Claude from using it: at once for a gateway, and within about a minute for a cloud role or authorization server (current behavior, may change). Removal has no effect on tokens already issued. For example, a token issued two minutes before an admin removes its gateway stays valid for the remaining eight minutes.